The React Spectrum (S2) plugin, listed in the Claude marketplace, supplies tools for browsing the documentation of React Spectrum (S2), Adobe's component library. According to its listing, the browsing includes three kinds of activity. The tools can list documentation pages and read them, they can search for the icons and illustrations that are available, and they can look up the styling token values that are available.